**Q: I run a small advisory shop with no tech staff. A colleague told me I could get Claude for Financial Advisors running on my own. Is that true?**

According to Anthropic, yes: setup is easy and does not need help from IT. First install the Claude for Financial Advisors plugin in Claude. Then begin with this prompt:

```
Onboard me to Claude for Financial Advisors
```

A guided setup takes over from there and walks you through connecting your tools, such as your custodian, portfolio, planning and CRM systems. The choice of which tools to connect is yours.